A marketer whose audience and recent emails sit in Klaviyo, Mailchimp or HubSpot can carry both along when moving email work into Claude. After the platform is connected, new emails are created for the same people, in the style of the earlier emails that already perform. HTML emails that come from some other place can be brought in too. The plugin that does this importing and learning is Migma.